Missing test coverage counts as a false positive for Anthropic's code-review plugin unless the repository's CLAUDE.md guideline file explicitly requires it, and general security issues are treated likewise. A CLAUDE.md issue that the code explicitly silences, for example with a lint ignore comment, also goes unreported. So do problems that existed before the pull request, code that looks buggy but is correct, nitpicks a senior engineer would not raise, and anything a linter will catch, which agents are told not to verify by running the linter. The list belongs to `/code-review` in anthropics/claude-plugins-official.